On Windows, `%LOCALAPPDATA%\Programs\ClaudeScience` is the program folder of the now-closed Claude Science desktop app. The install is per user, so the app registers under the signed-in user's **Settings > Apps > Installed apps** and not machine-wide. Launch logs and state go to a different folder, `%LOCALAPPDATA%\ClaudeScience`, and the app also keeps a sandbox state folder under `%LOCALAPPDATA%`.